**Since the Airmail plugin for Claude connects locally, my email content stays entirely on my Mac. Is that right?**

No, that reads too much into the word "locally." The Airmail listing in the Claude marketplace makes two separate statements. First, the Airmail MCP bridge, meaning the link between Claude and the Airmail email client for macOS, connects locally to Airmail on your Mac. Second, in the listing's words, "Data retrieved by AI tools is processed by your chosen AI provider." The local part is therefore the connection to the Airmail app. Whatever the tools fetch through that connection is still processed by the AI provider you have selected.